To make a routing fix carry forward in an IT help channel, the owner does two things in the thread where the mistake happened: points out the error and asks Claude to remember the correction. This covers an answer given where the owner should have decided, as well as a handoff that was unnecessary. Later requests then follow the fix, because Claude Tag updates its channel memory, the instructions it keeps for that channel.